An operations analyst at a trucking company spends too long piecing together web addresses by hand to pull weather data from Xweather. His manager also wants a weather map picture in the morning report, and the dispatch team would rather have data sent to them than keep asking for it.

The Xweather API & Maps plugin, listed in the Claude marketplace, addresses each of these requests. It is used to build Xweather Weather API request URLs and also to run them, which replaces his manual assembly. For the report, the plugin generates static map images, and it can produce map tile URLs as well. For the dispatchers, it helps set up push data delivery, in which data is sent to the receiver. Among the Xweather products that the plugin covers are Raster Maps and Webhooks, alongside the Weather API and MapsGL.